Suppose a team is choosing among several designs and only some of them have analysis results. The analyzed designs get scored. For each design that has not been analyzed, the missing result is reported as a gap, option by option, and no score is ever imputed to close it. Claude is given this handling of partly analyzed trade studies by the `trade-study-report` skill, which belongs to Anthropic's Claude for Manufacturing plugin.